**Binder Gauntlet: judging the design panel**

Binder Gauntlet is a skill in Anthropic's anthropics/life-sciences repository for designing and checking de novo miniprotein binders. Its guide summarises the skill's `rubric.md` as a description of what a good run looks like. Four of the criteria concern the panel, meaning the set of designs kept at the end.

The first is the binding site. The report has to name residues that exist in the deposited structure entry and state what binding there would do. The guide gives a contrasting pair: "A hydrophobic patch" is not a reason, and "The face PD-1 engages in entry 4ZQK, so a binder there competes with PD-1" is one.

The second is the screen. Each kept design passed at least two structure predictors and a pose-agreement check, and the report shows the numbers per design and per predictor. A panel screened on one predictor inherits that predictor's blind spots.

Third, the controls (known binders and non-binders of the target) went through the identical screen before the designs did, and the dossier sets their numbers beside the panel's. When a screen cannot separate the target's known partner from a shuffled sequence, the panel's numbers say little.

The fourth criterion covers variety and originality. A good panel is structurally varied, and the report states how variety was measured. In the guide's words, "Thirty sequences on one backbone are one bet, not thirty." No design may share long stretches of sequence with the target, its natural partners or any binder in the structures or controls that the user supplied, and the report says how this was checked. A wider novelty search is left to the team as a hand check.